A university's PHP course-catalog assistant reaches Claude through a campus gateway that meters usage by department. The gateway checks a token, and the Claude API behind it checks a key. The old code gave the client both values.

Version 1 of the Anthropic PHP SDK throws `\InvalidArgumentException` when `apiKey` and `authToken` are passed together, so the two values take separate paths. The gateway token is the client's single credential:

```php
$client = new Client(authToken: $token);
```

The API key goes in an `X-Api-Key` header that a middleware adds to each request. That middleware makes no `withoutHeader` call.

One change belongs on the gateway. The Claude API expects one credential for each request, so the gateway must remove its `Authorization` header, which carries the token, before forwarding the request.